A topic brief is what the Legal plugin's `/brief` skill in Claude Cowork returns for one specific question. It is short and arranged in three parts: what was decided before, what's different now, and where the two don't line up. It also lists which parts of the prior review the question affects. Each point carries a link to the exact source it was drawn from.